Sofia, a mobile developer, is about to hand off a batch of background tasks in Claude Code and decides they should run on a different model. Her habit has been to quit the overview screen and relaunch it with another `--model` flag each time she changes her mind.

She can skip the relaunch. Agent view, the research-preview screen opened with `claude agents`, has a dispatch input at the bottom where a typed prompt starts a new background session. In Claude Code v2.1.172, typing `/model` in that dispatch input began setting a session-scoped dispatch model override. Sofia types `/model` there, sets the model, and then dispatches her tasks. The override is scoped to the session, and it needs v2.1.172 or later.